The tool-call test is the gate for retiring an old certificate authority (CA) on a Claude Enterprise MCP tunnel, both when setup created the CA and when you supplied it with its key. Once a tool call through the tunnel passes, ask an Owner (Owner or Primary Owner) to open **Certificates** on the tunnel's page and revoke the CA whose fingerprint you recorded at the start. Any install still using that CA sees its requests fail immediately, and they keep failing until an Owner adds the CA again or you replace it.